The kitchen faucet in Dmitri's house has dripped for a week, and he also wants the bare backyard redesigned before his daughter's graduation party. One job is small and the other is large, so he assumes that he will have to look for help in two different places.

The Thumbtack plugin for Claude is meant for both jobs. With it, users can ask questions about home repairs, maintenance or improvements and get matched with local pros, meaning professionals who work in their area. Thumbtack's listing in the Claude marketplace says: "From leaky faucets to landscape design, we've got pros for every home project." That breadth is the listing's own claim, and its two examples happen to be Dmitri's two jobs. After adding the plugin, he can ask Claude about the drip as a repair, ask about the yard as an improvement, and get matched with local pros.